The earnings-preview skill, found in the earnings-reviewer plugin of Anthropic's anthropics/financial-services repository, lists in its description the phrases that should trigger it. They are "earnings preview", "what to watch for [company] earnings", "pre-earnings", "earnings setup" and "preview Q[X] for [company]". The bracketed parts are placeholders for a company name and a quarter number. Once triggered, the skill has Claude prepare analysis ahead of that company's quarterly earnings report.